Before implementing a call to the Zoom Revenue Accelerator API, a developer should look up the exact scopes on the Zoom API Hub page for that particular operation. The reason is that each operation defines its own scope names, and those names are often granular. This advice comes from the partner-built Zoom plugin for Claude, whose rest-api skill states it in the notes of its endpoint inventory, `revenue-accelerator.md`.